"driver unclear — flag for controller" is the text that Claude is told to write, in place of an invented explanation, when the data behind a flagged financial line does not make the cause of its variance clear. The rule applies to the Driver entry of the month-end commentary table and comes from the variance-commentary skill in the month-end-closer plugin of Anthropic's GitHub repository anthropics/financial-services.